A librarian named Dele tags documents with subject labels and is skeptical that rewording instructions can change accuracy much. He asks whether anyone has measured it.

Anthropic reported a measurement when it launched the prompt improver, a tool in the Anthropic Console that has Claude refine existing prompts, on October 14, 2024. In a multilabel classification test, Anthropic gave Claude 3 Haiku 500 Wikipedia articles and titles and tested its ability to match article titles to a sentence pulled at random from an article. With the improved prompt, Claude 3 Haiku's accuracy increased by 30% compared with the original prompt. The figure is Anthropic's own result for that model on that Wikipedia task, so Dele's library documents would need their own test, which the Console's prompt evaluator supports.